**Claude Design Admin permission**

Claude Design Admin is an admin permission that works only in the standalone Claude Design app. On Enterprise plans, it lets an organization reserve three actions for users in custom roles where it's set to "Can manage": publishing a design system so anyone in the organization can attach it to a project, setting the default that new projects use automatically, and permanently deleting a design system. It gives no power to share, set as default, or delete a design system created in Artifacts.